**Q: My older code fetches skill versions from the Claude API using long numbers like 1759178010641129. Do I always need that timestamp, even when I just want the newest version?**

Not always. In the beta Get Skill Version endpoint, `GET /v1/skills/{skill_id}/versions/{version}`, the `version` path parameter is a string that takes either a version ID or the literal `latest`, which picks the skill's most recent version:

```
GET /v1/skills/{skill_id}/versions/latest
```

The number in your code is a Unix epoch timestamp. That addressing scheme applies to requests that carry the `skills-2025-10-02` beta header: those requests identify versions by timestamp, such as "1759178010641129", instead. So check whether your request sends that header, because it decides how the version is identified.